**rename, archive, delete a session. which webhook for each?**

Each action on a Claude Managed Agents session has its own webhook event (the feature is in beta):

- **Rename**, or any other change to session properties such as its configuration: `session.updated`.
- **Archive**: `session.status_terminated`. The same event also fires when a session dies from an unrecoverable error, so the type alone doesn't tell you it was archived.
- **Permanent delete**: `session.deleted`.

Webhooks carry only the event `type` and `id`, so after the first two you fetch the session with a `GET` call to see its current state. After `session.deleted` that call has nothing to retrieve, because the session object is gone. Take the event itself as final.